**Q: Email-agent demo, action instances: what shape?**

An action instance, the filled-in version of an action template that appears as a chat button, is shown as an object with two fields. `templateId` names the action template, and `params` is an object holding the parameter values. The action-creator skill in the email-agent demo of anthropics/claude-agent-sdk-demos illustrates this with a made-up example:

```
{
  templateId: "send_payment_reminder_acme",
  params: { invoiceNumber: "INV-2024-001", amount: "$5,000", daysPastDue: 15 }
}
```

Here the template is a payment reminder for ACME Corp, and the three params are `invoiceNumber`, `amount` and `daysPastDue`. The agent supplies these values, and the action runs with them once the user clicks the button.